**Q: If my hook callback in the Agent SDK fails, does the action still go ahead? I'd like it to stop instead.**

There is an option for that. Claude Code 2.1.317, released November 3, 2026, added `onFailure: "block"` for Agent SDK hook callbacks, the functions your application registers to run as hooks. With the option set, a callback that fails blocks the action instead of letting it run:

```
onFailure: "block"
```

Use it when the action should go ahead only if your callback actually completed. The option arrived in 2.1.317, so confirm that the version you run is at least that one. For an installed Claude Code, `claude --version` prints the version.